At an e-commerce company, Ingrid owns a job that loads Claude-generated JSON with no person reviewing it first. For her, an output that fails to parse is a worse result than one with mediocre content. A colleague's Python prompt evaluation combines its two grades like this:

```python
score = (model_score + syntax_score) / 2
```

She wonders whether she must use the same formula. In this line, `model_score` comes from the model grader and reflects content quality, while `syntax_score` comes from the code grader and reflects technical correctness, meaning whether the output parses. Averaging gives the two equal weight. That split is only a simple approach, and the weighting can be adjusted according to what matters more for the specific use case. Ingrid can give `syntax_score` the larger share, while a team that cares more about content quality can favor `model_score`.